`anthropic-storage-broker-` and `anthropic-review-broker-` are the name prefixes of the IAM roles in Anthropic's AWS account that call into customer-owned Amazon S3 storage for Enterprise Frontier Safeguards (EFS, in beta). An AWS organization policy exception that is narrower than account-wide has to allow two calls from those roles: `sts:AssumeRole` and `sts:SetSourceIdentity`. Allowing both should be enough. However, Anthropic has seen **Test setup**, the Claude Console check of your setup, pass only with the account-wide exception.